**Q: Tokens travel over the transport, so I figured the MCP Transports Working Group decides what tokens mean and who gets authorized. Correct?**

No. The Model Context Protocol (MCP) Transports Working Group lists four authorization topics as out of scope: authorization protocol mechanics, credential and token semantics, application identity, and authorization policy. Authorization mechanics stay with the Auth IG, and broader security requirements stay with the Security IG. The Transports group's part is narrower: it coordinates with the relevant groups on how a transport binding carries authorization data that has been agreed. A question about how a credential moves across a binding involves Transports, while a question about what that credential signifies does not.